**Recovering from an unresponsive Claude Code supervisor**

When the supervisor that hosts Claude Code's background sessions stops responding, the fix is to stop it with `claude daemon stop --any`. Supervisors are on-demand by default, and `--any` is the confirmation for stopping one of those. Be aware that the hosted sessions are stopped along with it. To spare them and leave them running for the next supervisor to reconnect to, include `--keep-workers`:

```bash
claude daemon stop --any --keep-workers
```